A routing workflow is a design pattern for applications built with the Claude API. The application sorts each incoming user request into a category and then sends it to a processing pipeline built for that category. The pattern replaces the one-size-fits-all prompt, in which every request gets the same instructions. It addresses a common problem in AI applications: requests of different types need to be handled in different ways.